Victor administers Google Workspace for a logistics company and already marked Claude as trusted so that employees could reach their Drive files. Now the finance team wants Claude to change spreadsheets, marketing wants help with decks, and Victor has drafted a checklist with three more approvals, one per file type.

He can discard the checklist. Live editing, in which Claude edits Google Docs, Sheets, and Slides in a pane beside the chat on Claude on the web and Claude Desktop, uses the same Claude for Google Drive app. A Google Workspace admin approves that app once, and no separate approval is needed for Docs, Sheets, or Slides. Inside Claude these remain separate connectors from Google Drive, which users toggle on from the plus sign under "Connectors."